`output_config={"effort": "low"}` sets the effort level of a Messages API request to `low`, the cheapest and fastest level. For Claude Haiku 5.5, effort is the main control over speed and cost. The request's `max_tokens` value, a hard limit on generated length, should leave room for thinking. In the Python SDK:

```python
client = anthropic.Anthropic()

message = client.messages.create(
    model="claude-haiku-5-5",
    max_tokens=1024,
    output_config={"effort": "low"},
    messages=[{"role": "user", "content": "Name the main complaint in this review in 1 sentence: [review text]"}],
)
```